“Account limit reached” tells you that your organization holds the maximum number of linked accounts for the cloud you picked in Claude Platform's Verification Portal. To link more, get in touch with your account team or Anthropic support. The same words can appear in a second situation: you're granting access again to an existing linked account after a failed refresh, and you click **Next**. In that case, contact Anthropic support and say that the account is already linked.